Claude Ship uses AI, so it may miss bugs, security vulnerabilities, or other issues in a pull request. The caution covers the whole set of GitHub pull request agents offered on Team and Enterprise plans: Code Review, which finds problems, PR Steward, which pushes fixes, and Claude Approvals, which applies an approval policy. A pull request that has passed through these agents can still contain defects that none of them reported.